**Which IDs are needed to fetch a past memory snapshot?**

Two IDs go into the path: the store's and the version's. Claude Managed Agents (beta) nests its snapshots, called memory versions, under the memory store and not under a single memory, so the URL has no `memory_id` segment. A `GET` on `/v1/memory_stores/{memory_store_id}/memory_versions/{version_id}` responds with everything the list view shows for that version plus its complete `content`. This operation is GetMemoryVersion.